Some mathematics problems pose a definite claim, while others only ask to improve, extend or strengthen an existing work or to find a significant result. `/math-proof:siege`, from the math-proof plugin, handles both in its first round. For a posed claim, the judge (the sub-agent planning each round) adopts the entire statement and drops none of its parts. For an open-ended request, the judge must commit at once to a single precise statement, the most significant it believes this attempt can establish, marked OPEN until settled. Either way, round 1 produces exactly one ledger line tagged [GOAL].